Halfway through a long tabletop-game session, an AI game master on Claude Opus 5 stops reusing its stored story history on certain turns. The developer traces a pattern: it happens whenever the app flips from free narration to a mandatory dice roll, or back again.

The cause is how prompt caching on the Claude Messages API interacts with `tool_choice`, the parameter that sets whether and which tool Claude must call. The app alternates between these two values:

```json
{"type": "auto"}
```

```json
{"type": "tool", "name": "roll_dice"}
```

Changing `tool_choice` between requests invalidates the cached messages. The tool definitions and the system prompt stay cached, so only the story history is lost.

To avoid that trigger, keep the value the same across turns. One way is to stay on `auto` and ask for `roll_dice` in the `user` message, then check for a `tool_use` block, because Claude might answer without the call.